Stuck in a method that isn't asynchronous, Grace needs the answer from a call that hasn't completed, so her patch to the official Anthropic SDK for C# simply blocks until it does:

```csharp
var message = client.Messages.Create(parameters).Result;
```

REVIEW.md in anthropics/anthropic-sdk-csharp reports this as Important under the repository's own rules for hand-written code. The rule names three forms, `.Result`, `.Wait()` and `.GetAwaiter().GetResult()`, when used on an unfinished task. Swapping one form for another does not help Grace, because all three are listed.

There is one exception: use inside a synchronous `Stream` or `Dispose` override is not covered. Grace's method is neither, so she awaits the task instead of blocking on it.